Price and rate limits are both affected when a Claude API application uses the `thread` field, so a cost or capacity plan should account for it. The feature behind that field can be combined with `cache_control`, and SDK helpers for it are organized by programming language. Its name is Message Threads.